**Rolling out a packaged design system from the console**

Once a brand is packaged as a plugin, Claude Desktop on third-party (3P) needs two things: the marketplace that holds it, and the name of each plugin that counts as a design system. In the Enterprise Admin Console these sit on separate pages under **Organization settings > Desktop 3P**. The marketplace is added on **Plugins**, where **Ref** takes a full commit and not a branch or tag. Entries like `acme-design-system@acme-brands` go on **Capabilities**, in the **Design systems** row. **Save changes** finishes the job, and a restart of the app shows users the result.